# Briefing: the LawY plugin for Claude

**What it is.** LawY is a plugin listed in the Claude marketplace. Its listing carries the line "Efficiently work with your legal matters and documents from within Claude." LawY calls the legal work it holds "matters," and the plugin lets a user work with those matters and their documents directly from Claude.

**How it connects.** The plugin works through the LawY MCP server, the component that supplies the tools for acting on LawY content from Claude. The listing names three things that the server lets a user do with documents within their matters: read them, write them and move them.

**How search is described.** According to the LawY listing, the content of documents is indexed for two kinds of search. One is keyword search and the other is meaning-based search. The listing says that this indexing helps users find relevant information and work more efficiently across large matters.

**What tools it provides.** The server has 11 tools, given here in alphabetical order:

1. `add_document`
2. `create_folder`
3. `list_granted_documents`
4. `list_granted_folders`
5. `list_granted_matters`
6. `move_document`
7. `read_document_text`
8. `read_original_document`
9. `request_document_upload`
10. `search_granted_documents`
11. `update_existing_document`

**Where to add it.** The marketplace page for LawY has an "Add to Claude" link, which opens in a new tab.